A Claude Code deep link, meaning a `claude-cli://` URL that opens Claude Code in a new terminal window, can be hosted anywhere, provided the platform that shows it allows custom URL schemes. Where the link is hosted has no effect on where the session runs. The session always opens locally, on the computer where the link was clicked.